**Can I disable just one tool from an MCP server and leave the rest usable?**

Yes. Claude's mid-conversation tool changes (beta, beta header required, on supported models such as `claude-fable-5-2`) handle MCP connector tools at two levels. For one tool, set the block's `tool` field to an `mcp_tool_reference` with `server_name` and `name`:

```json
{
  "role": "system",
  "content": [
    {
      "type": "tool_removal",
      "tool": {"type": "mcp_tool_reference", "server_name": "tickets", "name": "close_ticket"}
    }
  ]
}
```

For the whole MCP toolset, use `mcp_toolset_reference`, which takes only `server_name`:

```json
{"type": "mcp_toolset_reference", "server_name": "tickets"}
```

Either reference works in `tool_addition` blocks, which offer tools, as well as in `tool_removal` blocks, which withdraw them. The change applies from that message onward.